ADX, short for Agentic Digital Experience, is Netomi's product for making a brand's whole website respond to each visitor. Netomi President Justin Wexler describes what it does during a visit: as customers explore the site, ADX weighs competing priorities across marketing, commerce, and service, and it adapts the experience around them.